**My big request errors instantly, and nothing seems to reach the API**

*Strange one. With the Claude API Rust SDK, I set `max_tokens` to 30,000 and called `create()`. It errored right away, too fast to be a network problem. I haven't touched the timeout. What's rejecting it?*

The SDK itself is rejecting it. Under the default timeout, the non-streaming `create()` call fails before sending anything whenever `max_tokens` is higher than 21,333, and 30,000 is over that line. Requests above 21,333 need to be streamed:

```rust
let params = params.max_tokens(30000);
let mut stream = client.messages().create_stream(params).accumulate().await?;
let message = stream.final_message().await?;
```

`create_stream` sends the request as a stream, and `final_message()` hands back the whole reply, so your downstream code still receives one complete message.